**We're building a multilingual support bot and have narrowed it to Claude Sonnet 5.6 or Claude Haiku 5.5. How consistent is each one across languages?**

Anthropic's Global-MMLU data helps here. Global-MMLU extends the MMLU test set to 42 languages, and each zero-shot score is a percentage of that model's own English score, measured with adaptive thinking at `max` effort.

Across the 14 non-English languages reported, Claude Sonnet 5.6 runs from 95.0% in Yoruba to 99.2% in Spanish. Claude Haiku 5.5 runs from 87.0% in Yoruba to 98.1%, a top figure shared by Spanish and Brazilian Portuguese.

These ranges tell you how far each language sits from English for a given model. They aren't intended as a ranking of the two models, so test both on the languages your customers write in.